**The refusal rule for risky async tool calls**

The refusal rule for applications that use async tools on the Claude Messages API is this: decline a risky call, such as a deploy, until the application's own records show that the required approval or check passed. Async tools let Claude keep working during slow calls, so the risky call may come early. The records have to be written from the approver or the checking system directly. Values that Claude sends, and text that a tool passes along, must never fill them.